HIPAA readiness applies to organizations whose work involves protected health information (PHI). On Claude in Microsoft Foundry it is one of two data handling arrangements available by request, the other being Legacy zero data retention. Foundry's status is conditional: it counts as an eligible service only if your organization meets the requirements, so review them before sending data.